A maintenance supervisor is called in to explain why the plant's average efficiency collapsed overnight. A spreadsheet shows one press at zero, yet his crew logged no breakdown. It turns out that no data came in for that press, and the spreadsheet filled the gap with 0.

The OEE reference in the `daily-production-report` skill of Claude for Manufacturing warns about this mistake: "A machine with no data is not a machine at 0% OEE." OEE is Availability × Performance × Quality, and counting an unmeasured machine as 0% drags the plant average down and invents a maintenance crisis.

The check that guards against it is that every asset in the plan appears in the output. Of the five sanity checks listed before reporting, the reference calls this the one most likely to be got wrong.